**`prefix_binding_mismatch` as the signal to count**

`prefix_binding_mismatch` is the entry to look for in a Claude API response's `input_transformations` while `prefix_mismatch_behavior: "drop_block"` is on (beta `thinking-binding-controls-2026-08-01`). Count, per session, the responses that contain one, then fix the history edit behind them. `"drop_block"` has three proper roles: measurement, a recorded stopgap during a fix, and a planned drop such as after your own summary. It should never stay enabled to mask a change your code keeps making, and evals on your own workload should come before any reliance on it.